**I'm filling in an allowlist for a config file. What exact Claude model IDs can take citable search results?**

Twenty IDs support `search_result` blocks, the content blocks that let Claude cite your own retrieved text. Grouped by family, they are:

- **Haiku:** `claude-haiku-4-5-20251001`, `claude-haiku-5-5`
- **Sonnet:** `claude-sonnet-4-6`, `claude-sonnet-5`, `claude-sonnet-5-5`, `claude-sonnet-5-6`
- **Opus:** `claude-opus-4-5-20251101`, `claude-opus-4-6`, `claude-opus-4-7`, `claude-opus-4-8`, `claude-opus-5`, `claude-opus-5-5`, `claude-opus-5-6`
- **Fable:** `claude-fable-5`, `claude-fable-5-1`, `claude-fable-5-2`
- **Mythos:** `claude-mythos-preview`, `claude-mythos-5`, `claude-mythos-5-1`, `claude-mythos-5-2`

Copy the Haiku 4.5 and Opus 4.5 entries with their date suffixes, `20251001` and `20251101`. They are the only two supported IDs that end in a date.